Did the stored certificate authority (CA) sign the stored server certificate? A Claude Enterprise MCP tunnel install has to answer yes before it moves onto a CA that setup added, whichever deployment tool it uses. The answer counts as yes only when the check prints `OK`, and otherwise you go no further and revoke nothing. Helm and Docker Compose both get the answer from OpenSSL 3 with `openssl verify -no-CApath -no-CAstore -CAfile`, followed by the CA file. A research preview tunnel in claude.ai must be on release 3.0.0 or later for this procedure.